**`m["capabilities"]` blows up on a Claude model object in Python. The API returns JSON, so what gives?**

Over raw HTTP the Claude Models API does send nested JSON, with entries like `"image_input": {"supported": true}`. The Python SDK doesn't hand you that as a dictionary. It turns every field into a typed attribute, `capabilities` included, and bracket access raises `TypeError`. Follow the same path with dots:

```python
m = client.models.retrieve("claude-opus-4-8")

# m["capabilities"] raises TypeError
if caps := m.capabilities:
    caps.image_input.supported
```

The names match the JSON keys, so `capabilities`, then `image_input`, then `supported` becomes `m.capabilities.image_input.supported`. The `if` covers the case where `capabilities` is `None`.